**Output files of the Pitch Agent template**

The Pitch Agent managed-agent template in Anthropic's anthropics/financial-services repository puts its artifacts in the `./out/` directory. The pitch deck is saved as `./out/pitch-<target>.pptx`, where `<target>` is a placeholder for the target of the pitch, and the model is saved as `./out/model.xlsx`. The two files are produced via `pptx-author` and `xlsx-author`.

```
./out/pitch-<target>.pptx
./out/model.xlsx
```